A Model Context Protocol (MCP) server cannot always start a request to its client when messages travel over certain transports such as HTTP. To understand that constraint, it helps to compare against a channel where messages flow both ways seamlessly. That reference point for full MCP communication is the stdio transport, built on standard input and output streams.